**Carrying a sandbox result over to a client tool**

A total computed in the sandbox of the Claude API code execution tool is invisible to a client-side shell tool, because variables, files and state do not persist between the two. The value reaches the shell only if Claude includes it explicitly in the next tool call. Since a model such as `claude-opus-5-6` can sometimes assume shared state, developers spell out both points in system prompt instructions:

```text
- Variables, files, and state do NOT persist between different execution environments
- If you need to pass results between environments, explicitly include outputs in subsequent tool calls rather than assuming shared state
```